Agent version numbers in Claude Managed Agents are sequential integers, and the first is 1. An agent, the stored object defining model, system prompt, tools, MCP servers and skills, receives the next integer each time a `POST /v1/agents/{id}` update actually changes it. Each of those versions is immutable once written. The history only grows: it is append-only, and a past version cannot be edited.